Marketing Brain - SaaS, eCommerce & Sales is a plugin listed in the Claude marketplace on claude.com. Its publisher is Poptin. The listing opens with the line "Marketing expertise at your fingertips," and the plugin's name identifies the three areas that this expertise addresses: SaaS, meaning software as a service, eCommerce, and sales.